A calendar feature at a wedding-planning startup should show when each admin statement about a security control ends. The developer knows the raw record has the control's name and a date, but not where they go in the standardized event.

Both land in the `entity` object. For an `org_security_control_attestation_updated` activity from the Compliance API, the OCSF 1.6.0 mapping (Open Cybersecurity Schema Framework, an open schema for security events) sets `entity.type_id` to the constant `99` (Other) and `entity.type` to the constant `Security control attestation`. It copies `control` unchanged to `entity.uid`, and `review_date`, the attestation's end date, unchanged to `entity.data.review_date`.

```python
event["entity"] = {
    "type_id": 99,
    "type": "Security control attestation",
    "uid": activity["control"],  # e.g. mdm_chat_required_organization
    "data": {},
}
if activity.get("review_date") is not None:
    event["entity"]["data"]["review_date"] = activity["review_date"]
```

This Python omits an absent or `null` date.